Limits on risk detection, the self-hosted Claude Managed Agents feature that flags risky sessions, fall into three kinds. For age, a reviewed session can be at most 28 days old. For size, checks skip very large sessions. For spend, the limit is $2,000 USD a day at list prices. Scope narrows coverage further, because a check looks only at sessions of the selected agents, and only an administrator can select agents.